Someone who works in several GitHub codespaces and wants Claude Code authenticated in all of them can rely on Codespaces secrets, which GitHub Codespaces exposes as environment variables in the container with no extra step. The secret holds one of two values: an API key saved as `ANTHROPIC_API_KEY`, or a token generated with the `claude setup-token` command and saved as `CLAUDE_CODE_OAUTH_TOKEN`.